**Claude Code plugin that bundles an MCP server, toggled mid-session. Does the prompt cache survive? And what does a code intelligence plugin add?**

Claude Code treats enabling or disabling such a plugin under the same prompt cache rules as connecting or removing an MCP server. The outcome depends on tool search, which defers the session's MCP tools and is the default on supported models. With tools deferred, Claude Code keeps the tool list from the conversation's first request, so nothing already cached is disturbed. When tool search is off or unavailable, tools load upfront, and adding a tool definition or deliberately removing one invalidates the cache.

As for the second question, enabling a code intelligence plugin gives Claude the LSP tool.